The finance lead at a design agency worries that an automated onboarding job will quietly buy extra seats whenever a batch of contractors arrives. She asks the developer whether the job should first count remaining seats and pick a tier for each person.

With the Claude API's beta Create Invite endpoint, `POST /v1/organizations/invites`, neither surprise purchases nor tier selection come into play. On plans where members come from a finite pool of purchased seats, each invite takes a seat automatically from the lowest tier that still has one available. The request has no parameter for choosing a seat tier. If every seat is taken, the call fails with an HTTP 400 error and does not buy another seat. The job should therefore catch that 400 and report it, so someone can decide whether more seats are needed.